Can a Rust program call Claude without being tied to any version of the API? It cannot. Whether the program creates a message, lists models or uploads a file through the `anthropic` crate, Anthropic's beta Rust SDK, the request carries a version of the Claude API. That value is called the API version. All Claude API requests use one, and in this release of the Rust SDK it is `2026-10-21`.